# Worked Example: Predicting Which Workflow Agents Rerun

A Claude Code dynamic workflow is a script that orchestrates subagents inside an isolated runtime, away from the conversation, keeping intermediate results in script variables instead of Claude's context. Because the runtime tracks each agent's result along the way, a run can be resumed within the same session. On resume or relaunch, Claude Code replays agents in start order, and each one either returns its saved result or executes again.

Take a script that starts agents A, B, C, and D.

**Case 1: reordering.** All four completed, and you edit the script to start A, C, B, D. Position one still holds A, which comes back from cache. Position two now holds C where B used to be, so its prompt differs from the previous run. The first mismatch reruns together with everything after it, which means C, B, and D all execute again despite having completed. A mismatch also arises without an edit when an earlier agent returns something different and that changes a later prompt.

**Case 2: stopping the whole run.** A, B, and C completed, D was working, and the script is unchanged. The first three return saved results and D starts over. No agent counts as failed.

**Case 3: a failure.** B failed at a usage limit, and C started after that and completed. B runs again, and C can run again too. Selecting B in `/workflows` and pressing `x` would have the same effect, since stopping one agent alone counts as a failure.

**Case 4: an older version.** Before Claude Code v2.1.305, relaunching an unedited script could also rerun completed agents when its `pipeline()` items (one unit of work per list entry) or `parallel()` tasks (work started simultaneously) each ran more than one agent. Updating Claude Code stops those reruns for new runs.